**Where the stdio transport and client class come from in TypeScript**

A TypeScript program that launches a Model Context Protocol (MCP) server and talks to it over stdio needs a transport class and a client class, and in SDK 2.0.0 or higher they have different import paths. The transport is on a subpath:

```typescript
import { StdioClientTransport } from "@modelcontextprotocol/client/stdio";
```

The client, the protocol error and the tool result type are at the package root, `"@modelcontextprotocol/client"`:

```typescript
import { Client, ProtocolError } from "@modelcontextprotocol/client";
import type { CallToolResult } from "@modelcontextprotocol/client";
```